A contractor inherits a half-finished Zoom Contact Center project from a bicycle rental company. Nobody can tell her whether the support feature was meant to run as an app or to be embedded in a web page, and a phone version is also planned.

She should settle that question before anything else. The Contact Center Web preflight runbook in the partner-built Zoom plugin, in Anthropic's knowledge-work-plugins repository, makes "Confirm Integration Surface" its first step: confirm the channel target and the integration mode for Web. Its reason is that the Contact Center app path and the web embed path have different lifecycle rules.

The phone version adds two checks. For mobile SDKs, the runbook says to verify the native service lifecycle and the order in which listeners, the handlers that receive events, are registered.